**Q: So if I hook up Invezgo, Claude can look at what I really hold and not just talk about the market in general. Have I got that right?**

You have. Besides Indonesian stock market data, the Invezgo connector reads information from your own Invezgo account. Its Claude marketplace listing names five things that it can read: your portfolio, your unrealized gain/loss, your watchlists, your trading journal and your trade summary. The stated purpose is to let Claude analyze your actual positions. A prompt such as "Summarize my portfolio performance", one of the listing's examples, relies on this account data. The access is for reading only, since the listing says all of the connector's tools are read-only.